When is the user role no longer enough on Claude Models on Google Cloud (Anthropic managed)? The predefined IAM role `roles/claude.user` covers permissions on workspace resources, among them `messages.create`, `messages.countTokens` and `environments.processWork`. It stops at permissions checked on the Anthropic organization, such as `usageAnalytics.list` and the `externalKeys.*` family. A caller who needs one of those and is being given a predefined role has exactly one choice, `roles/claude.admin`.